`thread` can appear in a Claude API request without the developer ever writing it. The field belongs to message threads, which let calls after a conversation's first send only their new messages, and an SDK helper or tool runner may add it automatically. Reading the application code is therefore not enough to know whether threads are active. Inspect a request in the form it was actually sent.